Victor, a directory engineer at a state revenue office, is staring at two empty boxes in Microsoft Entra's provisioning settings, one for an address and one for a secret. He wants Entra to send users and groups to Claude for Government.

Both values come from the SCIM provisioning settings on the Identity and access page. The **SCIM base URL** is the address that receives user and group updates. Entra calls its field the *Tenant URL*, while Okta calls it the *SCIM connector base URL*. For the secret, a tenant administrator clicks **Generate token**, which requires at least one verified domain, and pastes the resulting bearer token into the provider's *Secret Token* field or its equivalent. The full token is shown only once, so Victor copies it before clicking Done.